Teams that want to explore data, pull out insights or query platform objects may prefer not to click through dashboards or write their own custom queries to do it. The Claude marketplace entry for Insider One claims to offer a way around both steps. The tool it credits is Insider MCP, which the entry presents as designed for use in enterprises.